Everyone in Omar's section knows their Evidence professor keeps returning to the same pet topic. Omar wants his practice questions to reflect that habit.

By default, the `cold-call-prep` skill in the Law Student plugin of Anthropic's claude-for-legal repository will not know about it. The skill says it does not predict jurisdiction-specific niche questions. If a professor has known hobby horses, meaning favorite recurring topics, the student can capture them in the class notes of the plugin's config file:

```
~/.claude/plugins/config/claude-for-legal/law-student/CLAUDE.md
```

The skill has Claude load that file for classes, professors and learning style, so once Omar records the habit there, the skill can weight its questions accordingly. Without such notes, it works from general patterns.